**The conditional details pattern, shown with DOCX**

"Conditional details" names a progressive disclosure pattern for Agent Skills: `SKILL.md`, the Skill's main file, displays the basic content and links out to the advanced content. Claude reads an advanced file only when the user needs that feature.

```markdown
# DOCX Processing

## Creating documents

Use docx-js for new documents. See [DOCX-JS.md](DOCX-JS.md).

## Editing documents

For simple edits, modify the XML directly.

**For tracked changes**: See [REDLINING.md](REDLINING.md)
**For OOXML details**: See [OOXML.md](OOXML.md)
```

Here the advice for simple edits is inline, while tracked changes and OOXML details each have a linked file.